`fiatGap` is the per-row value that the `tres-recon-gaps` skill, in the TRES Finance plugin for Claude Code, computes to express a reconciliation gap in fiat currency. It multiplies the token gap by the unit price:

```
fiatGap = reconciliation (token gap) × fiatValue.unitPrice
```

Both inputs come from the TRES Finance `assetBalance` query, whose results include `calculatedBalance`, `historicalBalance`, `reconciliation` and a `fiatValue` object holding `value`, `unitPrice` and `fiatCurrency`.